Your job has saved its identity token to a file, and the Anthropic Terraform provider now has to learn where that file is and which rule, service account and organization to use on the Claude API. It may also need a workspace, given as `workspace_id`, when the rule covers several workspaces or every one. All of this goes into a federation profile. For a profile called `deploy`, save it as `configs/deploy.json` in the configuration directory and set `ANTHROPIC_PROFILE` to `deploy`.